A first-year law student has been handed a tangled hypothetical about a landlord, a tenant and a broken staircase. He doesn't yet know what to search for, and he would like help thinking through the question itself before he hunts for cases.

The Descrybe Legal Engine plugin in the Claude marketplace covers that early step. Its Descrybe Connector, which gives Claude access to legal research tools for U.S. primary law, can help analyze a research question. The first tool named on the plugin's listing is `analyze_legal_question`.

With the connector added to Claude, the student can bring his hypothetical as a research question and ask for help analyzing it. The same connector can also search cases by legal concept or exact wording, so the analysis and the case search are available in one plugin.